**My users sometimes wander off for hours and come back the next day. I figured the code execution container dies after five idle minutes, so do I have to rebuild everything?**

You don't. Idling for about 5 minutes causes a container of the Claude API's code execution tool to be checkpointed, which is different from expiring. Send a request with that container's ID in the `container` parameter and it is restored, provided you're still inside its 30-day window.

The real deadline is 30 days after the container was created, counted from creation and not from last use. A user returning the next day can therefore continue in the same container if you saved its ID. After day 30 the container has expired and can't be reused; send the request without `container` to get a new one.